More loop iterations per turn, but no promise of finishing: that is what server tools get when Claude requests are processed asynchronously. A synchronous Messages API request holds a connection open, whereas a request in the Message Batches API does not, which lets its server-side agentic loop keep going longer. If the turn is still incomplete when the loop stops, the batch result reports that with `stop_reason: "pause_turn"`.